**Q: My visitor overrides `visitBlockParams` and the Java compiler says it overrides nothing. Claude SDK v3. What happened?**

That method was renamed. On the message content class in Java SDK v3 (API version `2026-10-21`), the `BlockParams` part of a method name became `ContentBlockParams`, so your override should be `visitContentBlockParams`. Four other v2 methods follow the same rule:

- `ofBlockParams` becomes `ofContentBlockParams`
- `blockParams()` becomes `contentBlockParams()`
- `isBlockParams()` becomes `isContentBlockParams()`
- `asBlockParams()` becomes `asContentBlockParams()`

In beta, the old names contained `BetaContentBlockParams`, and that part also becomes `ContentBlockParams`. The content class itself was `MessageParam.Content` in v2 and is the top-level `MessageContentParam` in v3, so update references to the class in the same pass.